**The `amount` parameter of Set Spend Limit**

`amount` is the body parameter that gives the size of the cap in the Claude API's beta Set Spend Limit method (`POST /v1/organizations/spend_limits`). It is a string holding a non-negative integer in decimal form, counted in the minor unit of the organization's billing currency. For USD the minor unit is the cent, so `"50000"` stands for $500.00.

```json
{
  "amount": "50000",
  "scope": {"type": "user", "user_id": "user_01WxYzAbCdEfGhJkMnPqRsTu"},
  "period": "monthly"
}
```